After a year of using AI on most assignments, a graphic designer is happy with this week's deadlines but uneasy about the next five years. He wants to know what to watch for over that longer stretch. Claude Academy's AI Fluency for Creative Work course names two long-term pitfalls of using AI in creative practice: convergence and skill atrophy.

The Delegation and Diligence lesson sets these two apart from the immediate pitfall, which is reaching for AI when you do not know what you want. For the designer, the lesson fits because it aims to help learners recognize these pitfalls and know when to delegate and when not to. He can apply its Delegation-Diligence loop, a method for breaking down when and how to use AI, and keep convergence and skill atrophy in view as he decides.